**Briefing: Agentic Workflows and Predictability**

*Definition.* Anthropic's guide "Building Effective AI Agents" uses the term agentic workflow for the structure of how agents operate, including how they communicate, hand off tasks and collaborate toward shared objectives. Individual agents behave dynamically, whereas workflows are predefined and static. The guide names sequential and hierarchical as the two common agent workflow patterns.

*What a sequential workflow is.* It uses predetermined control flow with defined execution paths, so transitions between agents are predictable. The guide calls this ideal for repeatable processes like document approval chains or compliance checks. Because sequential workflows provide clear audit trails and deterministic behavior, they are well suited to regulatory environments where process consistency and traceability are critical.

*How the path is chosen.* Two mechanisms are available. Software-defined decision points include conditional logic based on task outcomes or system state changes. With AI-driven routing, models decide the application's control flow from intermediate results and contextual factors. A hybrid approach keeps the reliability of predetermined paths while allowing adaptation based on content analysis or dynamic conditions.

*What a team gains and gives up.* The key advantage, according to the guide, is operational predictability. A team can map out the entire process flow, estimate execution costs and debug issues by examining specific workflow stages. That predictability costs flexibility when edge cases or novel scenarios don't fit the predefined structure.